**Q: I've been drafting an investment thesis and I'm honestly unsure how many arguments to make. What does the initiating-coverage skill expect?**

A: Aim for 3-5 clear thesis pillars, the main arguments that hold up the investment case. That range comes from the quality checklist of the initiating-coverage skill, part of the equity-research plugin in the anthropics/financial-services repository. The count alone does not satisfy the checklist. Each pillar in the initiation report must be supported with specific data and quantification, and the financial impact must be quantified for each pillar. The thesis also has to identify catalysts and attach timelines to them.